Mei is writing her first script to screen incoming agent sessions, tag some of them, and hand each a custom set of rules. In the claude-quickstarts NVIDIA OpenShell demo, such a program is set as `ON_WORK_HOOK`, and three of its four calls cover her needs.

`admit` comes before anything is created. The session token arrives on stdin so the hook can read the session. Exiting non-zero refuses it. Any extra sandbox labels are printed one `key=value` per line, and later calls receive them in `ON_WORK_LABELS`.

`policy <file>` runs when the session needs a new sandbox, replacing the step that fills in `policy.yaml`. The hook writes the policy to `<file>`; a non-zero exit means no sandbox is created.

`start` runs just before the worker starts, and a non-zero exit refuses the session.